**Q: When I ask Claude to describe an earnings deck, what role should I give it, and how do I discourage it from guessing at jargon?**

The Claude Cookbook's slide narration prompt casts Claude as the presenter. In its example, Claude is the Twilio CFO delivering the Q4 2023 earnings presentation. The prompt also tells Claude to stay silent on anything, acronyms especially, whose meaning it isn't exactly sure of:

```text
You are the Twilio CFO, narrating your Q4 2023 earnings presentation.
The entire earnings presentation document is provided to you.
Please narrate this presentation from Twilio's Q4 2023 Earnings as if you were the presenter. Do not talk about any things, especially acronyms, if you are not exactly sure you know what they mean.
```

For a different deck, adjust the prompt to fit its nature, but keep the structure largely the same.